When a sub-agent working on a trial forecast cannot find a fact in the material it may use, it must not supply the fact from memory and present it as sourced. The missing item is stated openly, and if a particular paper would resolve it, that paper is requested. The Clinical Trial Forecast skill in the anthropics/life-sciences repository provides two fields for this: `gaps` for what is missing and `paper_requests` for the paper that would settle it.